A finance analyst is handed a spreadsheet of the company's old applications, showing size, age and importance, and is asked which one would pay back an upgrade. The sheet cannot answer, and the engineers add that they check most machine-converted code by hand. Both details match the Planned level, the second of four in the example maturity model from Anthropic's code modernization playbook. At that level, basic legacy inventories exist and record lines of code, age and criticality, but they come without sophisticated ROI (return on investment) analysis. Some automated conversion tools help with the work, yet humans still manually verify most translations. For the analyst, the gap is characteristic of the level: a Planned organization knows what legacy systems it has, while detailed analysis of returns is still missing.